An architecture graduate is assembling drawings and photographs of her buildings to send with job applications. She wonders whether a plain gray and white style is a suitable choice for that kind of collection.

Anthropic's theme-factory skill, part of the anthropics/skills GitHub repository, contains a grayscale theme named Modern Minimalist, and the theme's file says what it is best used for. The file lists five uses: tech presentations, architecture portfolios, design showcases, modern business proposals and data visualization. Architecture portfolios appear by name, so her project falls within what the file recommends.

The same list would cover her if she later prepared a showcase of design work or a modern business proposal. She can check it under the heading "Best Used For" in `skills/theme-factory/themes/modern-minimalist.md`.